**Keeping settings consistent across Agent Proxy maintenance commands**

Whatever key file and corporate egress proxy settings you use to check a self-hosted Agent Proxy with `claude self-hosted-agent-proxy doctor`, reuse them when fetching a new version with `claude self-hosted-agent-proxy download`. One more setting has to carry over from the proxy's systemd unit into both Claude Code commands, and only when the unit defines it. That setting is `XDG_DATA_HOME`, passed through `env` right after `sudo`'s `-H` flag:

```bash
sudo -u agent-proxy -H env XDG_DATA_HOME=<path> /var/lib/agent-proxy/.local/bin/claude self-hosted-agent-proxy doctor --key-file /etc/agent-proxy/agent-proxy-key
```